The Claude Tag analytics page, at `claude.ai/analytics/claude-tag`, shows what Claude's work in Slack costs, broken down by channel and by kind of work. It has no breakdown by user. To see spend for each Slack user, an admin calls the cost endpoint of the Usage and Cost Analytics API instead. That endpoint is in beta, and the API is available to organizations on a Claude Enterprise plan.